**Two small shapes a custom hillclimb adapter fills in: `Turn` and `SplitScore`**

Eval results do not always arrive in the `.claude/hillclimb/<flow>/` layout. In that case the route to a hillclimb report is a function of your own that reads the data and returns a dict matching state schema v2, followed by a direct call to `render.render(state)`, the same one-liner that `build-report.mjs` uses. Two of the shapes such a function may emit describe very different things.

A `Turn` describes what happened. Each rep (one repetition of an example) can have a `transcript`, which is an array of turns. A turn needs a `role`, chosen from `"system"`, `"user"`, `"assistant"`, `"tool_call"` and `"tool_result"`, and a `content` string. The first three roles take markdown, and the tool roles take pretty-printed arguments or a pretty-printed result. When the model wrote a file or generated a plot at some step, the turn's optional `attachments` array records it, and the report draws it under that turn's content. Artifacts consumed at the turn go there too.

```json
{"role": "assistant", "content": "I wrote the **summary** file.",
 "attachments": [{"kind": "text", "ref": "out/summary.txt"}]}
```

A `SplitScore` describes how well a variant did. Only `score` is mandatory, while `ci_lo`, `ci_hi`, `n` and `significant` may be left out.

```json
{"score": 0.74, "ci_lo": 0.66, "ci_hi": 0.82, "n": 120, "significant": false}
```

The `significant` flag compares the score with the baseline. With the value above, the report shows the score in grey with a "within noise" badge.